**New models, a stop reason and thinking titles on 2026-12-21 (PHP)**

On 2026-12-21, PHP developers using Claude received two more models, one more reason a response can report for stopping, and titles for thinking in beta. These came with version 1.24.0 of the Anthropic PHP SDK. The beta feature is called thinking titles, the stop reason is `schema_enforcement_failed`, and the two model names are `claude-sonnet-5-6` and `claude-opus-5-6`.